Half of a fitness-tracker company's backend calls the Claude API directly, while another team works through Claude Platform on AWS. Both want an agent to call a firmware-version lookup that runs on company machines, and the AWS team wonders whether the feature is further along on one side.

The feature is custom tools in Claude Managed Agents self-hosted sandboxes: tools that your own code runs, which a worker inside your sandbox can serve. Its status is the same in both places:

| Platform | Status |
|---|---|
| Claude API | beta |
| Claude Platform on AWS | beta |

The beta header for it is `managed-agents-2026-04-01`. Both teams should plan for a beta feature and record that exact header value in their configuration notes.